To know whether another page of invites is available from the Claude API in the direction being paged, read the boolean `has_more` in the response. The invites themselves are found in `data`, an array whose items have the type `BetaOrganizationInvite`. The IDs at the two ends of that array are reported as `first_id` and `last_id`, either of which may be null. These four fields make up what `GET /v1/organizations/invites`, the beta organization API's List Invites endpoint, returns.